**Twenty-five threads, twenty agents, one level**

Twenty-five concurrent threads is the ceiling when a Claude Managed Agents coordinator delegates work, and a developer who reaches it can archive an idle thread to make room. Threads opened to consult an advisor model are excluded from that count. A separate limit of 20 applies to unique agents on the roster, though the coordinator is allowed to call several copies of any one of them. Delegation goes only one level deep. All three limits belong to multi-agent sessions.